A partner in a small practice wants to think about the firm's general contract positions for an hour, without being attached to any single client's file. The commercial-legal plugin in Anthropic's anthropics/claude-for-legal repository lets him detach from the current matter through its matter-workspace skill:

```
/commercial-legal:matter-workspace none
```

The plugin records which matter is active on one line of the practice-level CLAUDE.md, the file holding the practice profile, and it keeps no separate state file. The `none` subcommand therefore sets that `Active matter:` line to `none — practice-level context only`, and the skill confirms with the user. From then on the partner works at practice level only. To return to a client, he runs `/commercial-legal:matter-workspace switch <slug>` with the matter's short name.